Claude Managed Agents, Anthropic's suite of APIs for building and deploying agents, was added to Notion because users were asking for Claude, product manager Eric Liu said. Customers did not want to use one agent to talk to another; they wanted Claude directly in Notion. Liu called Managed Agents a great solution "because we just pulled in the API and it worked within the product." In his assessment, Notion's own agent is good at using Notion but not the best at coding, something he said Claude models are very good at.